**Q: I've run our governance committee for years, and I know a yearly cycle misses things. For the AI policy we drafted with Claude, which events should force an earlier look?**

Four events are worth writing into the policy as triggers for interim updates, alongside its annual review:

- **New tools:** when the organization adopts a new AI tool.
- **Violations:** after someone breaches the policy.
- **Regulation:** when regulations change.
- **Sector guidance:** when guidance for your sector calls for a change.

This list comes from Claude Academy's "Generate an AI policy" use case for nonprofits, and the reasoning behind it is the speed at which the AI landscape moves. The triggers supplement the annual review and do not replace it. If your committee wants the procedure written down formally, ask Claude to add a "Policy Amendment Process" section.